# Pull request review: a Python script that creates one Claude destination per team

The script uses the Anthropic Python SDK to add telemetry destinations, which tell the Claude API where to send OpenTelemetry spans. `teams` holds 14 entries, each with a URL and a key.

```python
client = anthropic.Anthropic()

for team in teams:
    destination = client.organization.telemetry_destinations.create(
        endpoint_url=team["url"],
        headers={"authorization": f"Bearer {team['key']}"},
        traces={"content_mode": "metadata_only"},
        workspaces={"type": "all"},
    )
    print(destination.id)
```

**Blocking: the loop exceeds the organization limit.** An organization can have 10 destinations, and disabled ones count. Fourteen don't fit. Consolidate them: one destination can cover all workspaces or a selection of up to 1,000.

**Blocking: every team would receive every span.** The API sends spans to each enabled destination that covers the workspace, and `{"type": "all"}` covers them all.

**Validate the inputs first.** An endpoint URL can be 2,048 characters long. A destination takes up to 20 request headers. A header name can be 128 bytes and a value 4,096 bytes, and all names and values together can be 16,384 bytes. Four values of the maximum length already use that whole total, before the names are counted.

**Keep the `authorization` header.** The description proposes an IP allowlist once we also export from Claude Platform on AWS. The addresses that deliveries come from can change there, so a request header has to authenticate them. For reading gateway logs, each delivery carries `User-Agent: Claude-Platform`.

**Credentials.** On the Claude API, run this with an admin sign-in or an `org:admin` token and leave `ANTHROPIC_API_KEY` unset, because the SDK sends that key instead. A Console Admin API key is always refused for changes to destinations.